**Q: My guard script for Claude Code exits 1 on a bad command, like any normal shell failure, but the command ran anyway. What happened?**

Exit 1 doesn't block on most events. When a Claude Code hook exits with a code other than 0 or 2 and prints no valid JSON output, the action proceeds on most events. To block, exit 2 and write the reason to stderr. Use exit 0 to report no objection.

The exception is a hook whose failure blocks the action. One example is a hook with `onFailure` set to `"block"`. Also be aware that some events follow their own exit code rules. `WorktreeCreate`, which fires when a worktree is being created, is such an event, so the general pattern may not describe it.